**Q: We run on Claude Platform on AWS. Can I reuse the bearer-token request for fetching a memory store, or does it change?**

It changes. Anthropic's example for Claude Platform on AWS calls a regional `aws-external-anthropic` host, signs the request with AWS SigV4 (AWS's request-signing scheme) using your AWS credentials, and passes a session token and a workspace ID as headers:

```bash
curl https://aws-external-anthropic.$AWS_REGION.api.aws/v1/memory_stores/$MEMORY_STORE_ID \
    -H 'anthropic-version: 2026-10-21' \
    -H 'anthropic-beta: agent-memory-2026-07-22' \
    --aws-sigv4 "aws:amz:$AWS_REGION:aws-external-anthropic" \
    --user "$AWS_ACCESS_KEY_ID:$AWS_SECRET_ACCESS_KEY" \
    -H "x-amz-security-token: $AWS_SESSION_TOKEN" \
    -H "anthropic-workspace-id: $ANTHROPIC_AWS_WORKSPACE_ID"
```

The region appears twice, once in the hostname and once in the `--aws-sigv4` string. The path of this beta Retrieve a Memory Store call stays `/v1/memory_stores/$MEMORY_STORE_ID`, where the ID has the form `memstore_...` and identifies a Claude Managed Agents container for agent memories.